**Q: A colleague says Claude used to open websites inside her Cowork sessions and now it can't. Could that be an org setting, and how would I check?**

It could be. Cowork has an in-app browser that lets Claude open and use websites in a browser pane during members' Cowork sessions, and an organization can turn it on or off. When it is disabled, Claude can no longer open or use sites in that pane.

The Claude Compliance API records the change as `org_cowork_browser_pane_enabled` or `org_cowork_browser_pane_disabled`. Query both to see the history of the setting:

```
GET /v1/compliance/activities?activity_types[]=org_cowork_browser_pane_enabled&activity_types[]=org_cowork_browser_pane_disabled
```